**Onboarding note for a teammate who has been granted Claude Viewer**

Welcome to the team. Your identity holds `roles/claude.viewer` (Claude Viewer), the smallest of the predefined Google Cloud IAM roles for Claude Models on Google Cloud (Anthropic managed). The role contains every `get` and `list` permission on workspace resources, which lets you explore a good deal in your first week.

Start with the models. `GET /v1/models` needs `models.list`, and `GET /v1/models/{model_id}` needs `models.get`. You hold both, as do people with `roles/claude.user` or `roles/claude.admin`.

Next, look through the team's files. `files.list` lets you call `GET /v1/files`. With `files.get` you can read a file's metadata at `GET /v1/files/{file_id}` and also download the file itself at `GET /v1/files/{file_id}/content`. All three predefined roles include these two permissions. Message batch results are open to you for download as well.

Skills work in a similar way. `skills.list` covers `GET /v1/skills`, and `skills.get` covers four routes:

```
GET /v1/skills/{skill_id}
GET /v1/skills/{skill_id}/versions
GET /v1/skills/{skill_id}/versions/{version}
GET /v1/skills/{skill_id}/versions/{version}/content
```

That means you can open a skill, see its versions, and fetch the content of any one version. Both skill permissions come with every predefined role.

Two things are out of reach for now. You can't send a message, because `POST /v1/messages` needs `messages.create`. You also can't count tokens, because `POST /v1/messages/count_tokens` needs its own permission, `messages.countTokens`. Counting tokens may feel like a read operation, but its verb is neither `get` nor `list`, so Claude Viewer doesn't include it. Both permissions belong to `roles/claude.user` and `roles/claude.admin`. When you start testing prompts, ask for Claude User.